**I set `display` to `"updates"` and Claude's reasoning blocks came back blank. Did I break something?**

No, blank reasoning blocks are what that value produces. In the Claude Messages API, `thinking.display` chooses which text thinking blocks hold, and `"updates"` splits the two kinds: reasoning blocks are empty, while progress update blocks carry summary text.

```json
{"thinking": {"type": "adaptive", "display": "updates"}}
```

This value is in beta, so the request must carry the beta header `thinking-display-updates-2026-08-18`. If you expected readable text in the reasoning blocks too, switch to `"summarized"`, which needs no header but gives you no way to tell updates from reasoning. The empty blocks don't reflect any change in what Claude generates or in your bill.